**If I leave an interactive Claude Code session overnight with a `/goal` and a slow background job, it'll keep checking in on its own indefinitely, right? That's how I remember it working.**

That was true before Claude Code v2.1.246, when idle check-ins had no cap. An idle check-in is a turn Claude Code starts by itself to have Claude review background work that a goal is waiting on. From v2.1.246, Claude Code starts no more than three of them per goal between your prompts. The third one tells you that idle check-ins are paused until you send another prompt. Separately, when the background job does finish, Claude Code delivers its result to Claude as a new turn without any prompt from you.